**Worked example: one task in Claude Code 2.0.34**

Suppose a developer starts a task in Claude Code Web and finishes it in the terminal on version 2.0.34 of Claude Code, Anthropic's coding tool. Each step touches a feature from an earlier or current release.

*Moving to the terminal.* The developer brings the work over with Web -> CLI teleport, supported since 2.0.24. If the terminal were set up for Bedrock, that same release would display `awsAuthRefresh` output when auth is required.

*Naming a file.* File path suggestions come from the native Rust-based fuzzy finder, which 2.0.34 introduced to improve suggestion performance.

*Finding related code.* The Explore subagent, added in 2.0.17 and powered by Haiku, searches through the codebase efficiently to save context.

*Settling the approach.* In plan mode, Claude asks questions more often than it did before 2.0.21, the release that added an interactive question tool. Version 2.0.21 also supports the MCP `structuredContent` field when a tool response includes it.

*Running a slow command.* A bash command runs long. Before 2.0.19 it would have been killed; from that version it is moved to the background automatically. The developer can customize this behavior with `BASH_DEFAULT_TIMEOUT_MS`.

*Switching to the editor.* For a new conversation in the VS Code extension, a setting added in 2.0.34 configures which permission mode the conversation starts in.